A front-end developer opened a web page file from her company's remote server in the Code tab of Claude Desktop and saw its markup as text. A week earlier the file list had not behaved that way.

Her administrator's policy explained it. Claude Desktop v7.37095.0 (2026-11-24) extended two keys in Claude Code's managed settings, `disableRemotePreviewScripts` and `disableBrowserExternalNavigation`, to also cover the Files pane. Where either key is `true`, the Files pane shows `.html` files from SSH and WSL sessions as code.

An administrator who wants this behavior and creates a new settings file for it adds `"parentSettingsBehavior": "merge"` to keep Desktop's policy:

```json
{
  "parentSettingsBehavior": "merge",
  "disableRemotePreviewScripts": true
}
```

Setting `disableBrowserExternalNavigation` to `true` has the same effect on the Files pane.